**Needs permissions** is the status shown at claude.ai/admin-settings/source-control for a Claude GitHub App installation that is still waiting on a GitHub organization owner. It can turn up during the first troubleshooting check when Claude in Claude Tag can't reach a repository, where the expected status in the **GitHub** section is **Connected**. Clicking **Review permissions** opens the pending approval on github.com.